A team lead at a software company has fifteen minutes to tell his staff what jobs they could hand to Claude if they paired it with BigID. He needs the complete menu.

The BigID plugin on the Claude marketplace lists six skills, each a named component for one kind of task:

- `bigid-access-graph` shows relationships between users, groups, permissions and data resources.
- `bigid-create-assessment-template` builds a new BigID PIA custom template.
- `bigid-create-jira-tickets-for-policy-violations` turns risk cases for a policy into Jira tickets.
- `bigid-regulations-and-frameworks` generates a compliance evidence report as a PDF.
- `bigid-security-posture` triages BigID DSPM security cases.
- `bigid-shadowai-and-ai-risk` triages DSPM cases scoped to AI risk and Shadow AI.

These six come alongside the official BigID MCP connector, which the plugin also includes.